**Can Anthropic confirm that our worker build is the one we meant to ship?**

*We rebuild our self-hosted Claude Managed Agents sandbox image nightly from upstream packages. If one night's build were tampered with, is there some check on Anthropic's end?*

No such check exists on Anthropic's side. Anthropic inspects neither your sandbox image nor your runtime, so it can't verify the worker build, and a supply-chain compromise in the image isn't detectable from where Anthropic sits. With self-hosted Managed Agents (beta), image quality and runtime hardening are yours. Recommended practices include dropping unnecessary Linux capabilities, running as a non-root user, and using a read-only root filesystem. Restrict outbound traffic to the endpoints your tools require as well, since without egress limits a compromised tool execution can reach arbitrary external hosts.